`claude mcp get` shows less about some servers since Claude Code 2.1.285, released September 29, 2026. For stdio MCP servers that plugins provide, the command was changed to hide the server's command, its arguments, and its environment values. The names of the environment variables still appear in the output.

```
claude mcp get
```